**Ready-made permissions or hand-written ones for a crossword generator**

A puzzle site's crossword clue generator is about to call Claude Platform on AWS. Its developer is choosing between attaching an AWS managed policy and writing a custom one, and wants to know what the custom route must cover that is easy to miss.

The easily missed part comes from how requests reach Anthropic. The platform's gateway calls AWS STS as the principal making the request, receives a JWT (a token), and forwards it to Anthropic. Since STS sees the caller's own identity, that identity needs `sts:GetWebIdentityToken` and `sts:TagGetWebIdentityToken`.

Principals with administrator access, or with the `AnthropicFullAccess`, `AnthropicLimitedAccess` or `AnthropicReadOnlyAccess` managed policy, have both already. A custom policy has to allow both explicitly. If one is absent, requests fail with a 403 `permission_error` naming it.